**Programmatic tool calling: parallel work versus step-by-step reasoning**

Programmatic tool calling, available on the Claude API through the code execution tool (`code_execution_20260120` or newer), lets a script written by Claude invoke tools without going back to the model for each call. That design strongly suits fan-out or parallel operations across many items, for example checking 50 endpoints or looking up 20 records. It suits strictly sequential workflows badly. Where every call depends on Claude reasoning over the previous result, the script has no way to skip the model round trip, so that saving is unavailable.